Six of the seven connector categories in Anthropic's Engineering plugin, from the knowledge-work-plugins GitHub repository, come with at least one included MCP server. The seventh has none, so users connect their own tool, with CircleCI, GitHub Actions, Jenkins and BuildKite named as options. That exception is the CI/CD category, which plugin files refer to by the placeholder `~~CI/CD`.